When the goal is to identify the best cash generator in a peer group, the metrics to show are free cash flow (FCF), FCF Margin, FCF Conversion and capital expenditure (CapEx) intensity; EBITDA and P/E ratios are dropped. A search for the fastest grower uses Revenue Growth %, User/Customer Growth and the compound annual growth rate (CAGR) of EBITDA, without margin metrics or leverage ratios. These selections are part of the decision framework in Anthropic's comps-analysis skill, located in the market-researcher plugin of the financial-services GitHub repository.